A dynamic workflow in Claude Code does not resume by itself when its session is moved to the background. The run continues only once Claude relaunches it inside the background session (the terminal-free session listed in agent view, a research preview opened with `claude agents`), and Claude Code may ask you to approve that relaunch first. If you check on the session and the workflow hasn't continued, the conversation shows a notice that it `could not be resumed`. The fix is to ask Claude to relaunch the workflow.